**Q: Command to unit test the custom detekt rules in anthropic-sdk-java?**

Use the Gradle wrapper and target the `test` task of the rules module:

```bash
./gradlew :anthropic-java-detekt-rules:test
```

The `anthropic-java-detekt-rules` module in the anthropics/anthropic-sdk-java repository contains the custom detekt rules for the Anthropic Java SDK's house style, and this command runs their unit tests. Tests for the rules are written in `AnthropicRulesTest.kt`. Two other commands belong to the same loop when you iterate on a rule: `./scripts/detekt-baseline` regenerates the `config/detekt/baseline-*.xml` files, and `./scripts/lint` runs ktfmt and detekt.